To keep the location of the identity provider's JWT out of a Workload Identity Federation profile, let the environment supply it. The Claude SDK uses `ANTHROPIC_IDENTITY_TOKEN_FILE` (a path) or `ANTHROPIC_IDENTITY_TOKEN` (the literal JWT) when the profile looks like this:

```json
{
  "version": "1.0",
  "authentication": {
    "type": "oidc_federation",
    "federation_rule_id": "fdrl_...",
    "service_account_id": "svac_..."
  },
  "organization_id": "00000000-0000-0000-0000-000000000000",
  "workspace_id": "wrkspc_...",
  "base_url": "https://api.anthropic.com"
}
```

The object missing here, whose absence triggers the fallback, is `authentication.identity_token`. Where a profile includes it, an example value is `{"source": "file", "path": "/var/run/secrets/anthropic.com/token"}`.